The `/kb-article` skill in Anthropic's customer-support plugin says to optimize every knowledge base article for search, on the grounds that "Articles are useless if customers can't find them." Its searchability practices are a title written in customer language, an opening sentence in plain language, the exact text of error messages, and common synonyms for the terms involved.